Three sales managers at a payroll company graded competitors for a shared slide. One wrote "good", another "ok-ish", and the third used ticks, so Hana, who has to merge the results, cannot line them up.

For feature comparisons, the competitive-brief skill in Anthropic's product-management plugin offers a simple rating scale that it recommends for most cases. It has four levels:

- **Strong**: a market-leading capability, with deep functionality, well-executed.
- **Adequate**: functional and gets the job done, but not differentiated.
- **Weak**: exists but is limited, with significant gaps or poor execution.
- **Absent**: the product does not have this capability.

The skill asks for a consistent scale across competitors, which Hana's slide lacked. With these labels, a rival's feature that works but stands out in no way is Adequate, and one that exists with major holes is Weak. The skill keeps a separate 0 to 5 scale for deep dives.